Couples tend to email a wedding venue on Saturday night, and the manager often replies on Monday, after they have booked a tour elsewhere.

In the Claude Small Business plugin, a skill and a command share a name, and both address slow replies. The speed-to-lead skill answers new inquiries fast with a reply and real meeting times, and flags hot leads. It uses Gmail, Google Calendar, HubSpot, Notion, RingEX Chat and Slack by default. The `/speed-to-lead` command does more: it answers new inquiries on nights and weekends and updates the CRM by running speed-to-lead, outreach-composer and crm-autopilot, asking for the manager's decision between steps.

The plugin requires a Pro, Max, Ultra, Team or Enterprise plan and is added under Customize, then Plugins, in Claude on the web or desktop. For off-hours inquiries plus CRM updates, the manager chooses the command from the `/` list.